**Section 2 of the sample Acme manual in claude-cookbooks: common intake list first, then extras per claim type. Correct?**

Yes. In the Claude Cookbooks' `cost_optimization/assets` folder, Section 2 of the manual for the made-up insurer Acme Insurance is titled "Claim Intake & Documentation Requirements". It opens with what Acme requires in every First Notice of Loss (FNOL): the policy number and named insured verification, the date, time and location of loss, the insured's own description, a police report number if law enforcement responded, party and witness details, damage photos and confirmation that coverage was in force. Additional documentation by claim type follows, starting with collision and comprehensive claims, which call for items such as a repair estimate or independent appraisal, the title or registration, and an odometer reading. These requirements are illustrative sample data.